**I signed in to Claude Desktop expecting my Claude for Government Web history to show up automatically. It hasn't. Is it still syncing?**

It isn't waiting on a sync, because the import from Claude for Government Web (the web app) is something you start yourself, whenever you are ready.

In Claude Desktop connected to Claude for Government, open **Settings**, go to the **Import & export** page, and click **Import…**. That opens the import dialog, which has you sign in to the web app, fetch your export, and review what will be added. Claude Desktop needs to be on version 4.29.0 or later, and your work email there must match the one on your web app account.